**Installing the SDK doesn't sandbox the desktop**

Sandboxing the machine, removing terminals and launchers, rejecting input that shouldn't be honored and distrusting screen content all happen in your driver and deployment or not at all. The precautions listed among the computer use tool's security considerations are still in force too. Of the five recommended steps for the computer toolset (beta, Claude Python and TypeScript SDKs), the SDK applies a single one: gating actions that have real effects, which it does by calling the `confirm` function you pass to the driver.